**Tracing a calculated value back to its data**

A DNA integrity number of 9.5 is a calculated value, so it has to point to the data behind it. The Allotrope Simple Model (ASM) entry below carries `calculated-data-identifier`, `calculated-data-name` and `calculated-result`, then links to a measurement by identifier and feature:

```json
"calculated-data-document": [{
  "calculated-data-identifier": "SAMPLE_B1_DIN_001",
  "calculated-data-name": "DNA integrity number",
  "calculated-result": {"value": 9.5, "unit": "(unitless)"},
  "data-source-aggregate-document": {
    "data-source-document": [{
      "data-source-identifier": "SAMPLE_B1_MEASUREMENT",
      "data-source-feature": "electrophoresis trace"
    }]
  }
}]
```

Traceability of this kind, through `data-source-aggregate-document`, is mandatory for calculated values in `instrument-data-to-allotrope`, a skill in Anthropic's bio-research plugin.